**Filters and modals in the tres-recon-gaps dashboard**

The tres-recon-gaps dashboard, part of the TRES Finance plugin for Claude Code, filters its rows by text search, by direction (All/Positive/Negative) and by platform, with the platform options auto-populated. All filters update the "X items" count pill in real time. An open modal closes when the user presses ESC or clicks on the overlay outside it.